**Timeline: one Slack channel's life in Claude Tag**

This sequence follows a single channel through Anthropic's beta Organization API.

**Before setup.** A lookup with List Slack Channels (`GET /v1/organizations/claude_tag/slack_channels`), with `slack_channel_id` passed as well, returns an empty `data`. This kind of lookup ignores `limit` and `page`.

**After setup.** The same lookup now returns the channel in `data`. Get Slack Channel (`GET /v1/organizations/claude_tag/slack_channels/{id}`) returns the channel with its settings. Without options, `settings` shows only what the channel stores, and a null there means the setting is inherited. With `include_inherited=true`, it shows what applies in the channel after the levels above it are counted.

**Preparing for removal.** An administrator sets `enabled` to `false` on the channel, because removal is refused while `enabled` resolves to `true`.

**The moment of removal.** `DELETE /v1/organizations/claude_tag/slack_channels/{id}` deletes the stored settings and the channel's Bundle Targets immediately. The channel's own `enabled: false` is one of those stored settings and is deleted with the rest.

**In the background.** The channel's sessions and their transcripts are deleted, along with its memory, its routines and the artifacts published from it. Nothing deleted in either phase can be restored. In Slack itself, the channel and its messages remain as they were.

**Afterward.** With its own settings gone, the channel inherits again. Claude's next use of the channel can set it up anew, and it then has a new identifier. For this reason, removal is not a way to keep Claude out of a channel.